**Value checks to update when leaving the legacy Usage and Cost API**

Treating a `null` workspace as the default one stops working for Claude Console organizations, because that workspace now appears under its real `workspace_id`. Comparisons against `"not_available"` or `"standard"` for usage lacking a geo or tier also break: `inference_geo` and `service_tier` are `null` there. The filter `inference_geos[]=not_available` keeps selecting geo-less rows. Cost formerly tagged only `standard` or `batch` shows its actual tier, and `"123.45"` becomes a six-decimal `amount` like `"123.450000"`, alongside `list_amount`. All of these are behaviors of the beta Usage and Cost Analytics API.